Lucia assigned three policy fixes to colleagues last week using her team's regulation tracker, yet none of them received a message about it. As the compliance lead at a software company, she wants to know what is missing.

Owner notifications in the `regulatory-legal` plugin, from Anthropic's claude-for-legal repository, have a prerequisite: a Slack MCP server in the environment, which is the connection the plugin needs for these messages. That covers gap assignments, due-date reminders and NPRM (notice of proposed rulemaking) alerts.

Without that server, the gap tracker and the comment tracker still work. The notifications simply won't post, and the skills flag ungated items in the status report instead. Lucia can read the status report for now, and adding a Slack MCP server to the environment meets the requirement for notifications.